Invented test messages feel too tidy to the developer of a Claude-powered furniture-assembly helper, so she plans to export a few hundred live conversations, save them as a test file, commit it, and sort out any cleanup next week.

The order needs to change. Those conversations would become the inputs of an eval, the examples that the app is run against and graded on. When eval inputs for a Claude app come from production traffic, two sets of questions are not optional: data retention, and PII (personally identifiable information). Both must be asked and resolved before the data is pulled. Raising them after the file has been committed is too late.

She therefore holds the export, puts the retention and PII questions to whoever owns the app, and gets answers. Only then does she pull the conversations and build the input file.